**Q: Skimming the Zoom plugin's WebSocket sample, it looks like the token goes right into the URL. Am I reading that correctly?**

You are. The WebSocket example in the Zoom plugin guide "Retrieve Meeting Details and Subscribe to Events" passes both the subscription ID and the OAuth access token as query parameters, named `subscriptionId` and `access_token`, on `wss://ws.zoom.us/ws`. The subscription ID identifies the WebSocket Event Subscription configured in the Zoom Marketplace portal, and the example reads it from an environment variable. The token comes from `getAccessToken()`, a helper that requests a Server-to-Server OAuth token.

```javascript
const accessToken = await getAccessToken();
const subscriptionId = process.env.ZOOM_WEBSOCKET_SUBSCRIPTION_ID;

const wsUrl = `wss://ws.zoom.us/ws?subscriptionId=${subscriptionId}&access_token=${accessToken}`;

ws = new WebSocket(wsUrl);
```